**Claude Cowork and chat as one Claude**

Claude Cowork and chat are now one Claude, according to an entry in Anthropic's Claude changelog. The central change is where Cowork's capabilities can be reached. In the words of the entry, "Everything Cowork does is now available from any conversation." The entry files the change under the Claude product and the Individual account type.

The practical effect shows up at the start of a request. A person can ask Claude a quick question or hand it a bigger task, and neither requires choosing a mode first. Anthropic names three examples of the bigger kind of task: a report, a spreadsheet, and a presentation. The announcement illustrated this with a chat in which Claude had made a slide deck, next to a sidebar tooltip reading "Chat and Cowork unified."

Existing work and configuration are kept through the change. Five kinds of things carry over into the unified Claude:

- chats
- Cowork tasks
- projects
- connectors
- skills

No activation step is involved either. Anthropic states that "there's nothing to turn on," so a user whose account has received the change has no setting to enable.

The change therefore has three parts that fit together. Cowork's functions are reachable from any conversation, small and large requests begin the same way, and what a user had already built up in chat or Cowork comes along.